**Q: One permission rule for every tool on an MCP server in Claude Code. Possible?**

Yes. Claude Code 2.0.70 added wildcard syntax for MCP tool permissions. The pattern looks like this:

```
mcp__server__*
```

The trailing `*` matches all of the tools from that server, so one rule covers them together instead of naming each tool separately. The wildcard works in both directions: it can allow all tools from a server, or it can deny all of them. Note the double underscores between the parts of the pattern.